Running the tool and posting its result are not the only duties of a worker you code yourself for a self-hosted sandbox in Claude Managed Agents (beta). There is also a behavior to copy from the SDK worker, which shows it in specific SDK versions. For every call to a custom tool, meaning a tool implemented in your code, have your worker act on that call's permission outcome.